**Q: A colleague already made a CA for our Claude Enterprise MCP tunnel, and several clusters share it. For my Docker Compose install, should I use hers or generate another?**

Use hers, provided that three things are true: it was created for the "Your own CA" option, it's active on the tunnel, and the setup component hasn't refused it. A certificate authority (CA) shared by several clusters is a typical case for reuse.

Take its `ca.crt` and `ca.key`, and skip both creating a CA and adding one to the tunnel. You still point setup at `/data/own-ca` and copy the two files into `data/own-ca`. After setup has run, delete your working copy of `ca.key` and keep the one in `data/own-ca`, which setup reads.